**`deliveryStatus.active`**

The `active` field reports whether a server is currently delivering events for a webhook subscription. It sits in the optional `deliveryStatus` object that an `events/subscribe` refresh may return under the Model Context Protocol Events extension (SEP-3415, created 2026-10-05, Final). A value of `false` carries two pieces of information: the server suspended retries after repeated failures, and the very refresh that returned the status has just reactivated delivery.

```json
"deliveryStatus": {
  "active": false,
  "lastError": "http_4xx"
}
```